Claude's prompt cache stays intact when the stable part of a request stays stable. Anthropic advises placing static context, meaning tool definitions and the system prompt, first and the growing conversation behind it. Volatile values should be kept out of the prefix, because a dynamic timestamp or ID in the system prompt can change across model calls and break the cache. Claude Platform also lets a developer add a system instruction as a message mid-conversation instead of editing the system prompt, which preserves the cache.